One entry for asynchronous batch processing on the Claude API has an outer part, the `custom_id` with its `params`, and an inner part, the model, token limit and messages. The Anthropic Python SDK has a type for each layer, and they are imported from different paths. For the Message Batches API, the outer type is `Request` and the inner one is `MessageCreateParamsNonStreaming`.

```python
from anthropic.types.messages.batch_create_params import Request
from anthropic.types.message_create_params import MessageCreateParamsNonStreaming

entry = Request(
    custom_id="request-2",
    params=MessageCreateParamsNonStreaming(
        model="claude-opus-5-6",
        max_tokens=16000,
        messages=[{"role": "user", "content": "Explain quantum computing basics"}]
    )
)
```